**Questions and answers: learning to write a first scheduled task for Claude**

*Which event teaches this, and when was it set to run?*
"Scheduled tasks: hand Claude the work you repeat every week" is a webinar from Anthropic and its partner Andela. It was scheduled for 10:00 – 11:00 AM PT on Dec 22, 2026. The format is a live session of 60 minutes about having Claude run recurring work on a schedule, and live Q&A comes after it.

*What does it explain about how a scheduled task operates?*
One part of the agenda walks through what happens on each run of a task. That same part gives the reason that a user's instructions should contain everything the task needs.

*Does it give advice on writing those instructions?*
Yes. Five habits are taught for writing a task that runs well without the user. Among them, according to Anthropic's event page, are asking for drafts, reporting on quiet days and keeping track of what's done.

*What does an attendee have at the end?*
The take-home material consists of ready-made prompts together with a one-week challenge, in which the attendee schedules a first task.

*Who are the featured speakers?*
Two are listed: Ethan Abrams, Customer Success, Anthropic, and Cory Hymel, Head of Research, Andela.